**Am I right that Zoom Rooms has account-level settings endpoints, separate from the per-room ones?**

Yes. The Zoom API groups four operations under the tag Zoom Rooms Account, and none of their paths takes a room ID. The Rooms reference in the Zoom plugin for Claude lists them as follows:

```
GET   /rooms/account_profile    # getZRAccountProfile
PATCH /rooms/account_profile    # updateZRAccProfile
GET   /rooms/account_settings   # getZRAccountSettings
PATCH /rooms/account_settings   # updateZoomRoomAccSettings
```

The first pair reads and updates the Zoom Room account profile, and the second pair reads and updates the Zoom Room account settings. Settings for one room use a different path, `/rooms/{id}/settings`. All are relative to `https://api.zoom.us/v2`.